Access Transparency has workspace scope and no off switch once it turns on in the organization carrying your Enterprise Frontier Safeguards (EFS) customers' traffic. This Compliance API record of Anthropic personnel's access to your data covers just the workspace where it was triggered. Other workspaces receive no records, with one exception: Access Transparency may already be on for your whole organization. The same behavior applies on Claude Platform, Claude Platform on AWS, and Claude Models on Google Cloud (Anthropic managed).